**Request access in AWS**, a step in offering zero data retention (ZDR) to end customers (your company's customers) on Amazon Bedrock, is performed one time for each AWS account. Repeating it in every region isn't needed. Time it for when the admin who accepts the terms is ready. Both the Amazon Bedrock console and the AWS CLI can make the request. Choose the CLI in three cases: the admin is another person and needs a link sent to them, the console won't let you request access, or you have many accounts to set up.